**`claude --resume` refuses to open yesterday's Code Mode session. Why?**

Most likely Code Mode is off in the launch you're resuming from. A Claude Code session that ran in Code Mode, the experimental feature where Claude writes JavaScript to make tool calls, can be resumed only with Code Mode on. Keep `CLAUDE_CODE_EXPERIMENTAL_CODE_MODE` at `1` whenever you run `claude --continue` or `claude --resume`. On macOS, Linux or WSL:

```bash
CLAUDE_CODE_EXPERIMENTAL_CODE_MODE=1 claude --resume
```

Setting the variable doesn't convert older sessions, though: one that began without Code Mode comes back without it, even when the variable is set. Also, a Code Mode session that has run with a Claude subscription or a Console account can't be resumed on a cloud provider such as Amazon Bedrock.